The member removal endpoint of the Claude Admin API, `DELETE /v1/organizations/users/{user_id}`, ends a person's membership in a Claude Enterprise organization. Any purchased seat the person occupied goes back to the organization's pool. Calling it takes an Enterprise Admin API key with `write:members`. Two limits apply. A member with an administrative role (`owner`, `membership_admin` or `primary_owner`) cannot be removed through it, and an organization whose identity provider manages membership with SCIM provisioning receives a 400 on removal requests.